**"Poor deconvolution" in spatial transcriptomics**

"Poor deconvolution" is one of the troubleshooting entries in the spatial deconvolution reference of the scvi-tools skill, part of Anthropic's bio-research plugin. Deconvolution estimates cell type proportions at each spot of a spatial transcriptomics sample, and it relies on a single-cell reference dataset to do so. According to that document, poor results arise when the single-cell reference doesn't match the spatial sample. The solution it gives is to use a tissue-matched reference.